**`plugin_not_available` in the Claude Tag organization API (beta)**

`plugin_not_available` is an HTTP 400 error code of Anthropic's beta Claude Tag organization API. It means that the update adds a Plugin that is not available to the organization. The `details` value is a `BetaPluginNotAvailableErrorDetails` object, which repeats the code and adds `plugin_ids`. That array of strings holds each identifier from the request that names no Plugin available to the organization, kept in the order the request sent them.

```
details: BetaPluginNotAvailableErrorDetails
  error_code: "plugin_not_available"
  plugin_ids: array of string
```